**Choosing between a command and an agent**

When a Claude Code plugin needs an action that the user initiates, the plugin-dev agent-development skill in anthropics/claude-plugins-official points to a command. When the plugin instead needs complex work with many steps to be handled independently, the skill points to a different component: an autonomous subprocess. That component is the agent, which the skill reserves for autonomous work.